**Q: My Zoom RTMS app gets `PARTICIPANT_VIDEO_ON` when someone turns on their camera. That means their video frames should start arriving by themselves, right?**

No. The RTMS troubleshooting guide in the partner-built Zoom plugin, part of Anthropic's knowledge-work-plugins repository, covers this symptom: the event arrives, but no participant video frames follow. `PARTICIPANT_VIDEO_ON` and `PARTICIPANT_VIDEO_OFF` only tell you whose camera is currently available. They do not automatically switch the data socket to that participant.

To get frames, your app has to ask for them. With the video media socket opened using `VIDEO_SINGLE_INDIVIDUAL_STREAM`, pick one `user_id`, send `VIDEO_SUBSCRIPTION_REQ` for it, and wait for `VIDEO_SUBSCRIPTION_RESP`.